A team lead at a shipping agency oversees the checking of thousands of forms. The same flaws turn up week after week, yet her agents treat each one as new, and she cannot list every possible problem in advance. She looks for a company that has solved something similar.

Wisedocs built its document verification pipeline on Claude Managed Agents and used cross-session memory, meaning memory that carries over from one session to the next. In the company's words, "we used cross-session memory to let our agents identify and remember common issues — including ones we didn't think about." That last clause addresses her difficulty, since the agents remembered recurring issues the team had not anticipated. Wisedocs reported that this sped up verification by 30%. Anthropic released memory for Managed Agents in public beta.